Thinking titles, short status lines streamed while Claude thinks, are listed as beta on Amazon Bedrock's `bedrock-runtime` endpoint for Claude Opus 4.6, Claude Opus 4.5, Claude Sonnet 4.6, and Claude Haiku 4.5. These four come with a caveat: Claude 4.6 and earlier models on that endpoint might reject the `thinking-display-titles-2026-12-01` beta header and return a 400 error. When that happens, omit the header from the Messages API request and choose another thinking display value.